**Q: How big was Wiz's Python-to-Go port with Claude Code, and how long did it take?**

According to Anthropic's Wiz customer story, it took roughly 20 hours, split into 10 hours of active development and 10 hours of testing. The library being ported was pypdf, a Python PDF library with over 20 years of development and more than 50,000 lines of code. Claude Code migrated it into a Go codebase of 18,413 lines. Wiz, a cloud security platform, had estimated that the same port done manually would take two to three months of a highly specialized engineer's time.